**Summary Indexed Documents: retrieval through summaries**

Retrieval-Augmented Generation (RAG) finds relevant text and hands it to a language model along with a question. The Claude Cookbook guide "Summarization with Claude" (published August 7, 2024) describes a variant called Summary Indexed Documents, which works at the level of whole documents. It combines document summarization, relevance scoring and an optional reranking step to retrieve relevant information and present it to the model. The guide says the approach excels when documents are large or when precise information retrieval is crucial.

The Python implementation, which calls the Claude API, is a class named `LegalSummaryIndexedDocuments`, built for sublease agreements. Four methods run in order:

1. `add_document(doc_id, content)` stores a document in the index.
2. `generate_summaries()` writes one summary per stored document. This step belongs at ingestion time, before any query arrives.
3. `rank_documents(query)` scores each summary against the query.
4. `extract_relevant_clauses(doc_id, query)` answers the query from the top-ranked document.

The index summaries are built from little input. The summarization prompt receives only the opening of each agreement, `content[:2000]`, because the initial ranking does not need much information. The complete text is read later, and only for the document chosen for extraction.

Two models share the work. `claude-sonnet-5-5` writes the summaries and extracts the clauses, while `claude-haiku-5-5` does the ranking as the cheaper, faster model. Ranking makes one call per summary on every query, so that repeated step is the one that goes to Haiku.